Halfway through a script that configures several Workspaces for a tutoring company, one call fails. Diego, the platform engineer running it, was changing the human review setting on that Workspace, and now he wants to know two things: whether the Workspace was left partly modified, and what to try next.

The response from the Claude API's beta Organization API has HTTP status 400 and the error code `human_review_not_available`. This code means that human review can't be set as requested on this Workspace, so the request changed nothing. Diego has no partial update to undo from that call.

For the next step, he reads the error's `message`, which says what to do instead. The details object, `BetaHumanReviewNotAvailableErrorDetails`, holds only `error_code: "human_review_not_available"`, so his script should log the `message` along with the code.